**Optional `image` blocks on browser use tool results**

An `image` block may be added to any result from Claude's browser use tool (`browser_toolset_20260801`) other than a tab-management result. Typically it is a screenshot taken after the action. Claude then receives the outcome without making a separate `screenshot` call. The excluded members are `new_tab`, `list_tabs`, `switch_tab` and `close_tab`, whose results consist of exactly one `browser_state` block.